A stargazing-forecast site inherited a startup script with a bare worker command and no options beyond an ID. The new maintainer wants to know which folder the Claude agent touches and what values apply when nothing is specified.

The command is `ant beta:worker poll`, the CLI worker for self-hosted Claude Managed Agents, which executes an agent's tool calls on your infrastructure. Its `--workdir` flag names the directory that tools operate in and that tool calls are sandboxed to. Left out, it is `.`, the current directory, so the folder depends on where the script was launched. The `--max-idle` flag defaults to `60s`. A `--log-format` flag is accepted too, and `ant beta:worker poll --help` covers both.

Spelling the values out removes the guesswork:

```sh
ant beta:worker poll --environment-id env_... --workdir /workspace --max-idle 60s
```